Closing the browser's panel gives control back to Claude, and reaching the time limit does the same. If either happens while a person is still signed in to a site, Claude remains signed in for that chat or task and can act as them, so a person who doesn't want that should sign out before either occurs. Both automatic returns belong to Claude's cloud browser, which Anthropic hosts on its servers and is gradually releasing in beta on Pro, Max, and Ultra.